**Fifteen minutes of lead time for new signing keys**

At least 15 minutes should pass between adding a key to the JWKS (an issuer's published public keys) and first signing with it. That lead avoids failed Workload Identity Federation exchanges on Claude Platform while Anthropic's key cache refreshes. The old key stays until its tokens expire. Managed providers usually do both unprompted. Operators of their own issuer, such as a SPIRE OIDC discovery provider, an Okta custom authorization server with a configured rotation schedule, or a self-managed Kubernetes cluster, should check their key rotation policy.